**Q: The worker in my self-hosted Managed Agents container errors out asking for the environment key. Do I just give it the key?**

No. That key reaches all sessions in the environment and shouldn't enter a per-session container. Check two things.

First, the version. A Claude Managed Agents worker runs on the per-session work secret alone from these releases onward:

| Tool | Minimum version |
|---|---|
| `ant` CLI | 1.32.0 |
| Python SDK | 1.5.0 |
| TypeScript SDK | 0.125.0 |
| Go SDK | 1.72.0 |

Second, the secret. Confirm that `ANTHROPIC_WORK_SECRET` inside the container holds the work item's `work.secret`. Scripts spawned by `ant beta:worker poll --on-work` don't receive that variable and must read the secret from stdin.